**Q: I figured short names like `/run` or `/test` are the best choice for my Claude Code plugin's commands, since they're quick to type. Agreed?**

The command-development reference in the plugin-dev plugin advises against both of those names. It lists `/test` as one to avoid because it conflicts with a common name, and `/run` because it is too generic. It also rejects `/do-stuff`, which is not descriptive.

The names it presents as good are longer and more specific:

- `/mylyn-sync` carries a plugin-specific prefix.
- `/analyze-performance` names a descriptive action.
- `/docker-compose-up` has a clear purpose.

All three of these recommended names join their words with hyphens, which matches the reference's convention for multi-word plugin command names.